WAG, short for workload authorization grant, is the MCP authentication option in Claude Managed Agents for agents that serve no particular user. With it, the agent calls an OAuth-protected MCP server as itself. An agent that triages all new support tickets is a good fit. An agent that works on behalf of one person, for instance by reading that person's email, is not: store that user's token in a vault for it. WAG is in beta on the Claude API, and organizations must request access.